**Why is `tool_runner` under `client.beta`? I'm on `claude-opus-5-6` and assumed this graduated ages ago.**

It has not graduated. The tool runner, the Claude SDK helper that handles the agentic loop, error wrapping and type safety, is in beta on every model. In the Python SDK the call looks like this, where `calculate_sum` is a function defined with the `@beta_tool` decorator:

```python
client = anthropic.Anthropic()
runner = client.beta.messages.tool_runner(
    model="claude-opus-5-6",
    max_tokens=1024,
    tools=[calculate_sum],
    messages=[{"role": "user", "content": "What is 15 + 27?"}],
)
```

Switching to `claude-sonnet-5-6` or `claude-haiku-5-5` leaves the status unchanged. The same goes for platform and API: the tool runner is beta everywhere it is supported, with the Messages API and with Managed Agents.